**Decision guide: getting a Claude skill to other people**

How a skill (a reusable set of knowledge and workflow instructions for Claude) reaches others depends on your plan and role.

**Are you on Free, Pro, Max, or Ultra?** Each person uploads skills to their own account. The routes below belong to Team and Enterprise plans.

**Are you an organization owner who wants everyone to have the skill?** Provision it for all users through organization settings.

**Do only a few colleagues need it?** Share it with them, provided an owner has enabled sharing. Recipients look in the "Shared with you" section of their skills list and toggle the skill on, although on Enterprise plans some shared skills arrive already turned on. They stay free to toggle it off at any point or delete it from their list altogether.

**Should a whole group receive it?** Group sharing is limited to Enterprise plans. If the group you want is not offered, an organization owner has to turn on the "Share resources with this group" visibility setting for it.

**Should anyone in the organization be able to install it?** Publish it, which requires that an owner has turned on publishing. Colleagues then install it from the organization's directory. In Cowork they click "Customize" in the left sidebar ("Explore" in the new look), click "+" to open the directory, choose the Skills tab, locate the skill, and click "Install." If they later toggle it off, it disappears from their sidebar but remains in the directory, ready to be re-enabled.

Sharing leaves you in control of the skill, while publishing hands it to your organization.